`client.beta().agents().create` belongs in setup code and should stay out of the request path of a Java application built on Claude Managed Agents (beta). Agents are persistent, so one creation call is enough. The application saves the ID that the call returns and hands it to each subsequent `client.beta().sessions().create` call in the Anthropic Java SDK. A request handler in production thus opens sessions with the stored ID and never creates the agent again.